**What did Anthropic add to the Console for prompt testing in July 2024?**

On July 9, 2024, Anthropic announced that users could generate, test and evaluate prompts directly in the Anthropic Console, its developer console. The announcement highlighted two new features. Automatic test case generation has Claude write sample inputs for a prompt, and side-by-side output comparison places the responses from different prompts next to each other. Anthropic presented these additions as a way to use Claude itself to arrive at the best responses for a developer's needs.